Sometimes it is simply not known whether a Claude feature works on a given provider platform, and that case gets its own label so it is not mistaken for a refusal. Three statuses give a definite answer: GA, beta and not supported. The fourth, for features verified neither as working nor as missing, is unconfirmed. Token counting with Claude Fable 5.2 and Claude Mythos 5.2 on Amazon Bedrock is an example of it.